Comparing the per-platform lists for Messages API classifier refusals (responses with `stop_reason` of `refusal` after a safety check declines a request) narrows the shared set quickly. Microsoft Foundry (hosted on Azure) names only five models, and one of them, Claude Sonnet 5.6, is missing from the Amazon Bedrock list. The other four also appear for Amazon Bedrock (bedrock-runtime), Claude Platform on AWS, both forms of Claude Models on Google Cloud and Microsoft Foundry (hosted on Anthropic). The models common to all these platforms are Claude Opus 5.5, Claude Opus 5, Claude Sonnet 5.5 and Claude Haiku 5.5.